To learn when Anthropic starts or stops restricting or banning an end customer on Claude Platform, keep the results of your last check and run a new one on a regular schedule. Each run lists user profiles and looks for differences in two fields, `enforcement_status` and `enforcement_actions`. If a profile that used to appear among the restricted and banned ones is gone, there are two explanations: it was deleted, or it shows no open action. Polling is needed because Anthropic provides no webhook events for these changes.